**How do I add a teammate to our Anthropic organization from a script instead of clicking through a UI?**

Use the Claude API's Create Invite endpoint, which invites a user to join the organization by email. Send a POST request to `https://api.anthropic.com/v1/organizations/invites` with a JSON body containing the person's `email` and the `role` they should receive.

The roles you may request depend on the organization type. Console and API organizations accept `user`, `developer`, `billing` and `claude_code_user`. Claude Enterprise organizations accept `user` and `managed`, and `managed` needs the `write:rbac_groups` scope in addition to `write:members`. On plans that draw members from a finite pool of purchased seats, the invite consumes a seat from the lowest tier with availability. When no seat is free, the request fails with a 400 error and no seat is purchased.